**I'm writing the client that creates sessions on our self-hosted Claude Managed Agents server. The agent has dynamic workflows. What should I do about cost?**

Set a session budget on every session whose agent has workflows. Dynamic workflows (beta) let the agent write a script that starts many agents, and by default a single run of that script can start 1,000 agents and last about a day. The budget amount is in cents, so "500" is $5, not $500. Expect some overshoot: when the session reaches its budget, each agent that is running finishes its current model request. With many agents in flight, a run can end up spending several times a small budget.